A data-cleaning agent on Claude Sonnet 5.6 runs in two places. In staging, engineers want to read why it merged two customer records. In production, analysts want the streamed answer to begin as early as possible.

Two values of `thinking.display` in the Claude Messages API cover this, and neither needs a beta header. For staging:

```json
"thinking": {"type": "adaptive", "display": "summarized"}
```

With `"summarized"`, reasoning blocks hold summary text and so do progress update blocks. Nothing distinguishes an update from reasoning, so the staging log can't label them separately.

Production uses `"omitted"`, which is the default on Claude Sonnet 5.6. Both kinds of block are then empty, and a stream carries no thinking text, so the answer starts sooner. Billing is the same under either value, and the value can differ between requests.